**Contract first or instructions first?**

*I assumed I should paste the lease at the top of my Claude prompt and ask my question underneath. How does Anthropic's sublease example order things?*

It runs the other way: the agreement comes last. The Python prompt opens with the task, lists the details to extract, shows a format example, and ends with the document.

```python
details_to_extract_str = "\n".join(details_to_extract)

prompt = f"""Summarize the following sublease agreement. Focus on these key aspects:

{details_to_extract_str}

Provide the summary in bullet points nested within the XML header for each section. For example:

<parties involved>
- Sublessor: [Name]
// Add more details as needed
</parties involved>

If any information is not explicitly stated in the document, note it as "Not specified". Do not preamble.

Sublease agreement text:
{text}
"""
```

`details_to_extract` is a list of strings naming what you want covered, such as parties, term and rent. Joining with `"\n"` puts one per line. `text` holds the agreement.